**How many different beta headers do I have to track for interleaved thinking across Claude models? I'm writing a lookup table keyed by model name.**

Only one: `interleaved-thinking-2025-05-14`. It applies to the Messages API, and two models require it, Claude Haiku 4.5 and Claude Opus 4.5. Your table therefore needs two rows, both with the same value:

| Model | Beta header |
| --- | --- |
| Claude Haiku 4.5 | `interleaved-thinking-2025-05-14` |
| Claude Opus 4.5 | `interleaved-thinking-2025-05-14` |

Interleaved thinking means that Claude reasons between tool calls, after seeing what a tool returned. On those two models it also depends on extended thinking, which is deprecated, so the request must use that alongside the header. Models with Available status, such as Claude Sonnet 5, get interleaved thinking by default on the Messages API as part of adaptive thinking.